**Templated resource parameters in the MCP Python SDK**

A templated resource is a Model Context Protocol (MCP) resource whose URI includes parameters. The MCP Python SDK parses those parameters out of the URI automatically and passes them to the resource's function as keyword arguments. The name used in the URI becomes the name of the argument, so `{doc_id}` in the URI arrives as `doc_id`:

```python
@mcp.resource(
    "docs://documents/{doc_id}",
    mime_type="text/plain"
)
def fetch_doc(doc_id: str) -> str:
    if doc_id not in docs:
        raise ValueError(f"Doc with id {doc_id} not found")
    return docs[doc_id]
```